**I've got several things running in Claude Code at once. Is there one status command that covers all of it?**

No single command covers everything. In Claude Code, how you check on running work depends on how you started it:

- Background sessions: run `claude agents`, which opens agent view (a research preview).
- A named background subagent in your current session: type `@` and the first letter of its name.
- Anything running in the background of the current session: use `/tasks`.
- Dynamic workflows, which are scripts that run many subagents and cross-check their results: use `/workflows`.

A subagent is a delegated worker inside one session, so `@` and `/tasks` concern your current session, while `claude agents` covers separate background sessions.